**Do I need a regex for IP addresses and durations?**

*I'm pulling server details out of logs with Claude structured outputs: host, IP, and how long an outage lasted.*

Supported string formats exist for all three: `hostname`, `ipv4` or `ipv6`, and `duration`. The full set that structured outputs schemas support has ten entries:

* Time-related: `date-time`, `time`, `date`, `duration`
* Addresses: `email`, `hostname`, `uri`, `ipv4`, `ipv6`
* Identifiers: `uuid`

For a string shape outside those ten, the `pattern` keyword is available, with a limited set of regex features. The formats apply to JSON outputs and strict tool use alike. Some rules and limits differ on Claude 5.5 and earlier models.